Crash dumps, which can contain conversation text, stay on disk until they are logged on Claude Desktop devices that block essential telemetry. Such devices record app crashes and some errors locally and do not send them. This behavior began for third-party (3P) deployments on 2026-12-01 with v18.19841.1, which also put details of recent app crashes and errors into the diagnostic report.